At a town council's online meetings, the host assigns a clerk to type what is said. The council's IT technician needs his Windows application to pick up each typed line along with who sent it.

These typed lines are manual closed captions, and the Zoom plugin's Windows Meeting SDK captions example (in anthropics/knowledge-work-plugins) handles them in `onClosedCaptionMsgReceived`. When `ccMsg` is non-null, the method wraps it in a `std::wstring`, converts it with the example's UTF-8 helper `wstringToUtf8`, and prints it behind a `[CC]` prefix. If the caption callback `m_onCaption` is set, the wide string and `sender_id` are passed to it, and that callback is where the technician's own code goes.

```cpp
void ClosedCaptionControllerEventListener::onClosedCaptionMsgReceived(
    const zchar_t* ccMsg,
    unsigned int sender_id,
    time_t time
) {
    if (ccMsg) {
        std::wstring wstr(ccMsg);
        std::string utf8 = wstringToUtf8(wstr);
        std::cout << "[CC] " << utf8 << std::endl;
        
        if (m_onCaption) {
            m_onCaption(wstr, sender_id);
        }
    }
}
```